**When the cookbook's observability agent checks CI status, which tools does it actually hit?**

For the prompt "What's the current CI status for facebook/react?", the run recorded in the Claude Cookbook's Observability Agent notebook (September 12, 2025) used four tools, all from the GitHub MCP (Model Context Protocol) server. The agent began with `mcp__github__list_pull_requests` and `mcp__github__list_commits`. After those completed, it called `mcp__github__pull_request_read` three times and `mcp__github__get_commit` once, then produced its result.

The prompt went through the cookbook's Python `send_query` helper from `observability_agent.agent`:

```python
result1 = await send_query("What's the current CI status for facebook/react?")
```

The prompt named no tools, and this list is the record of that one run.